A call in the Anthropic Go SDK can fail without the Claude API sending any error response, for example when no connection can be made. Checking for `*anthropic.Error` doesn't match such failures, because errors from outside the API use different types. For a failed connection, point `errors.As` at a `*url.Error`, which may have a `*net.OpError` inside it.

```go
var apierr *anthropic.Error
var urlErr *url.Error
if errors.As(err, &apierr) {
	// the API returned a non-success status
} else if errors.As(err, &urlErr) {
	// for example, the SDK could not connect
}
```